**As a non-lawyer using the regulatory-legal plugin, when will Claude stop and check with me?**

Before steps that carry legal consequences. For non-lawyer users, the cold-start-interview skill of the regulatory-legal plugin (`anthropics/claude-for-legal`) has Claude explain that it will pause ahead of signing a contract, terminating someone, sending a demand, filing something, clearing a launch, or responding to a regulator. At each such point Claude asks whether you have reviewed the matter with an attorney. It also puts together a short brief so that your conversation with the attorney goes quickly. This applies both to non-lawyers who have attorney access and to those who don't.